**Will older TLS versions keep working with the Claude API?**

*Our client failed the P-384 handshake with `wrong curve`. We could just enable `secp384r1` and skip TLS 1.3. Is that fine for good?*

Enabling `secp384r1`, the P-384 curve, is a valid fix for that handshake failure, but it isn't a permanent substitute. The Claude API will require TLS 1.3 in the future. Enabling TLS 1.3 is also the recommended fix for the move to P-384 certificate keys on `api.anthropic.com`, `platform.claude.com`, and `claude.ai`, so it handles both changes. When you turn it on, keep your existing TLS versions and curves enabled, because switching them off can break connections.